**How a model grades answers in the Claude Cookbook RAG evaluation**

Retrieval augmented generation (RAG) lets Claude answer from documents fetched out of a knowledge base. The Claude Cookbook guide on RAG, published July 2, 2024, measured end-to-end accuracy by handing each result to a second model that acted as judge. In the recorded run, Claude 3 Haiku wrote the answers and Claude 3.5 Sonnet graded them.

For every question the judge compared a Generated Answer, which the pipeline produced, with a Correct Answer, which served as the reference. Its reply had a fixed shape, with the reasoning first and the verdict second:

```
<content>
<explanation>The Generated Answer is correct. ...</explanation>
<is_correct>true</is_correct>
</content>
```

A failing answer received `<is_correct>false</is_correct>`.

Claude 3.5 Sonnet graded substance more than surface. It typically passed an answer that avoided contradicting the reference and kept the critical information, and two recorded verdicts show how far that tolerance went.

The first concerned upload file sizes. The reference, drawn from the Claude documentation of that time, gave 5MB for API uploads and 10MB for claude.ai uploads. The generated text listed both numbers as bullet points and added a remark about error messages. Neither the format nor the addition counted against it.

The second involved an omission. The reference recommended Voyage AI's voyage-code-2 embedding model, cited Voyage AI's figure of 17% better performance than alternatives, and added that the model achieves state-of-the-art results on general-purpose corpora. The generated text dropped that last point. The judge called it supplementary and marked the answer correct, because the model name and the 17% figure were intact.